A tool on an MCP (Model Context Protocol) server may be asked for readable text on one call and for complete structured data on another, so the choice of format is best left to whoever calls it. Anthropic's mcp-builder skill, in the anthropics/skills repository on GitHub, takes this position in its Node/TypeScript MCP Server Implementation Guide (SDK v2). A caller that states no preference gets Markdown, and a caller that wants data asks for JSON. The argument that carries this choice is named `response_format`.